**`claude mcp list`**

`claude mcp list` shows the MCP servers registered with Claude Code and connects to each one to check its health. An MCP server is a program that gives Claude tools it can call. A working server is marked as connected:

```bash
claude mcp list
```

```text
Checking MCP server health…

quickstart: http://localhost:3000/mcp (HTTP) - ✔ Connected
```

If a locally hosted server displays an error in place of that status, check that its process, for example `node server.mjs`, is still running in its terminal.